When Claude builds your iOS app, installs it, launches it, or checks it in a simulator during a Claude Code Desktop session on macOS, a live view of the device screen shows up beside the chat. You don't type a command or switch on a setting to make that happen, because running the app in a simulator is what triggers it. The view is the iOS Simulator pane, currently in public beta.